Getting a summary of a Git repository's changes, with suggested next actions and warnings, is the job of one example command in the plugin-dev plugin for Claude Code. Before Claude writes the summary, the command gathers the current branch with `git branch --show-current`, the short status with `git status --short`, recent commits with `git log --oneline -5`, and the remote status with `git fetch && git status -sb`, all as inline bash calls. Its frontmatter scopes Bash to git with `allowed-tools: Bash(git:*)`. The file is `.claude/commands/git-status.md`, invoked as `/git-status`.